**Growing a trial, then ending it**

An online bookstore screened only its customer-service team's prompts for two weeks. The developer now wants to add the marketing team, and next month to cover the whole company, but the pop-up where she first chose teams is no longer in front of her.

In Inference hooks for Claude Enterprise, which send requests to your AI security server for a verdict, that dialog box opens when you set **Inspect** to **Only selected roles**. After the switch, roles are added or removed in the role selector under **Inspect**, in the **Who is inspected** section. The marketing role goes in there.

For company-wide inspection, turn **Limit by role** off and confirm. That turns **Only selected roles** off and also removes every excluded role, so an organization that had exclusions loses its list at this step.